Legacy ZDR is named in the only exception to the Zero Data Retention (ZDR) ineligibility of Claude Managed Agents, Anthropic's beta agent harness. The exception reads as a pair of conditions: the product is self-hosted Claude Managed Agents, meaning the whole service runs on your own infrastructure, and it is under Legacy ZDR. In that setup you are the one storing the session data, which consists of conversation history, sandbox state and outputs. Outside this case, Managed Agents is not currently ZDR eligible.